**Code and environment settings don't merge in Anthropic SDK tracing**

Mixing the two ways of configuring OpenTelemetry in the Anthropic SDK can undo a setting. Imagine a deployment with `ANTHROPIC_OPEN_TELEMETRY_PROPAGATION=false` whose Python code builds `Anthropic(open_telemetry={"traces": {"content_mode": "content"}})`. Propagation, the sending of trace context and baggage headers, goes back to its default of on, because the code left that key out. The cause is the `open_telemetry` option (`openTelemetry` for TypeScript, Java and PHP, `OpenTelemetry` for C#, `option.With…()` for Go, `.open_telemetry()` for Rust): once passed, it overrides its environment variables as a whole.